Claude Duet (research preview) takes feedback and issue reports directly in its chat. Tell the agent in plain words what happened, and it passes your report to the team behind Claude Duet. If it misread an email thread or closed a task too soon, for example, you can describe that in a message.